`prompt=login` and `max_age` do not force a fresh login in signing in with Claude (beta). An app can put either one in its authorization request, but the person is not made to sign in to Claude again as a result. For information on when the person last signed in, the app reads the `auth_time` claim.